Does your Claude Enterprise MCP tunnel install use a setup token? If it does and your forward proxy intercepts TLS, the image that holds the setup component and `mcp-proxy` must trust the proxy's certificate authority (CA), whichever inspection choice you made. If it uses your own certificates and no setup token, that image isn't rebuilt. Build no more than your choice calls for, as an image that trusts the CA lets the forward proxy read tokens. The image in question is `tunnel-gateway`.